A `*-httpx2` instrumentation package is not the fix when tracing or mocking libraries that patch `httpx` miss requests from the `anthropic` Python SDK 1.x, which runs on the fork `httpx2`. Any package with such a name should be verified as a real, populated release before a project depends on it. The fix is `httpx2.alias_httpx()`, called before those libraries or `httpx` are imported; for instrumentation, that means the top of the application entry point.

```python
import httpx2

httpx2.alias_httpx()
# instrumentation imports come after this line
```